**Q: I pass a server called `docs` to the TypeScript Agent SDK, but my `.mcp.json` also has a `docs` entry. If I reconnect or disable it by name, which one gets hit?**

The one you configured through the `mcpServers` option or `setMcpServers()`. When a name also matches an entry in a settings file such as `.mcp.json` or `~/.claude.json`, both `reconnectMcpServer(serverName)` and `toggleMcpServer(serverName, enabled)` target your SDK-configured server, not the settings-file entry. That resolution order requires Claude Code v2.1.257 or later.

```typescript
// q is the Query object returned by query()
await q.reconnectMcpServer("docs");
await q.toggleMcpServer("docs", false);
```

The first call reconnects the MCP server. The second enables or disables it, and disabling disconnects the server and removes its tools. The Claude Code version that toggling needs depends on the kind of server.